`pip install "anthropic[mcp]" "mcp>=1.24"` sets up a Python environment for wrapping a Model Context Protocol (MCP) server as custom tools in a Claude Managed Agents (beta) self-hosted sandbox. The command puts an MCP SDK next to the Anthropic SDK, which the client-side MCP helpers require. Those helpers take the tools that an MCP server lists and turn them into runnable tools, the form that the sandbox worker accepts.

```bash
pip install "anthropic[mcp]" "mcp>=1.24"
```